The escalation threshold is a system-prompt setting that participants tune in the customer-support breakout of Anthropic's agent-sdk-workshop repository. It tells the support agent when to pass a ticket on instead of resolving it. Two example wordings are "Escalate anything involving Enterprise customers" and "only escalate if the KB has no answer", where KB means the knowledge base. The breakout treats the system prompt as the interesting part of the exercise, because support agents succeed or fail on their escalation judgment.